**`current_value` in `claude_desktop_allowed_folders_changed`**

In a `claude_desktop_allowed_folders_changed` Compliance API update, `current_value` is always set and describes two Claude Desktop folder lists: one for Mac and Linux, one for Windows. `mac_and_linux_all_folders` and `windows_all_folders` are always set. True means "All folders" is chosen, so that list limits nothing, and false means the list applies. `mac_and_linux_folder_count` and `windows_folder_count` give the number of folders, with 0 meaning "No folders" is chosen. A count is null or absent exactly when its matching `_all_folders` field is true.

```json
{
  "mac_and_linux_all_folders": false,
  "mac_and_linux_folder_count": 3,
  "windows_all_folders": true,
  "windows_folder_count": null
}
```